**Q: I clicked Connect for a plugin's connector in Claude Desktop on 3P, went through the browser page, and eventually got "Sign-in for `<server-name>` timed out." What happened?**

The `claude://` link never made it to the app in time. In Claude Desktop on 3P (third-party), a sign-in to a plugin's remote MCP server times out when that link doesn't reach Claude Desktop within five minutes. One cause is that the browser doesn't open the link. That happens when a browser policy blocks `claude://` links, or when you don't let the browser open Claude Desktop. Another possible cause is on the authorization server's consent page, which can block the link through its `Content-Security-Policy` header.